**Q: I assumed compaction on the Claude API only squeezes tool output and leaves my users' messages word for word. Is that right?**

No. Compaction (`compact_20260112`, beta header `compact-2026-01-12`) is a whole-transcript operation. User messages, assistant messages, tool calls, tool results and even earlier compaction blocks are all flattened into one summary. That breadth is why it handles every kind of context growth, not just tool results. The cost is that it is lossy by design, and overly aggressive compaction can lose subtle but critical context whose importance only shows up later. What you describe is closer to tool-result clearing, a separate feature that replaces old `tool_result` blocks with a placeholder and leaves user messages and assistant reasoning untouched.